Console sign-in on a self-hosted Claude Managed Agents server reuses an existing registration. The server's console authenticates people through the native ("public") application that the administrator registered in the identity provider for terminal login, the flow that developers run with `cma-server-admin login`. Having that application in place does not complete the job, because console sign-in has setup of its own that the administrator still has to finish.